**If I pick the TypeScript tutorial program over the Python sample, do I get server tool handling for async tools included?**

No, neither has it. The sample Python async tool loop and every program in the tutorial "Build an async tool loop" leave out server tools, the MCP connector and programmatic tool calling.

Async tools on the Claude Messages API let you answer a slow custom tool call with a `running` result and send the outcome later. When your application combines them with any of those three features, you add the cases for requests that have server tools to the loop yourself. One situation those cases cover is ending a call while Claude's last response has a server tool call or an MCP connector call with no result.